**Our chat turns on `claude-opus-5-6` use `max_tokens=8192`. Is that fine to reuse when we ask for a conversation summary?**

Raise it for that call. Claude Opus 5.6 writes long summaries, so an on-demand compaction request (Claude API beta, header `compact-2026-09-04`, parameter `"compaction": {"type": "summarize"}`) should set `max_tokens` to at least 16,000 on this model.

At the `xhigh` or `max` effort level, set at least 64,000 and stream the response. When streamed, the `compaction` block arrives complete in one `content_block_start` event, with no `content_block_delta` events.

The headroom matters because `max_tokens` caps the entire call, including thinking before the summary, and a call that reaches the cap returns no summary. Ordinary turns can keep their own limit.